Aisha keeps a calendar reminder for the day her team's Claude Code runner credential lapses, and she is no longer sure the date is right. Missing it would matter: in a Claude Code self-hosted environment (public beta, Team and Enterprise plans), no runner can register with an expired environment secret.

The runner, the process that executes Claude Code cloud sessions on her hosts, publishes the date itself. From v2.1.346, its Prometheus endpoint `GET /metrics` includes `claude_code_self_hosted_runner_environment_secret_expiration_timestamp_seconds`, the Unix time at which the runner's environment secret expires. Aisha can alert on that value well ahead of the deadline and delete the reminder.

Before the expiry time, she creates a new secret on the environment's **Configuration** tab. One exception affects her dashboard: the series is absent on a runner started with a work order, so such runners show no value.